Someone building a C# kiosk for a hot-air balloon company wants to handle the wind lookup personally whenever Claude requests it. Their first attempt grabbed the first piece of each reply and broke on replies that held only text.

With the C# SDK tool runner (beta), each yielded message contains content blocks, and a tool call has to be picked out of them. `TryPickToolUse` tests each block, and `FirstOrDefault` returns the first match or null:

```csharp
await foreach (var message in runner)
{
    var toolUseBlock = message
        .Content.Select(block => block.TryPickToolUse(out var toolUse) ? toolUse : null)
        .FirstOrDefault(toolUse => toolUse is not null);

    if (message.StopReason != "tool_use" || toolUseBlock is null)
    {
        continue;
    }
    // Run the tool and push messages here.
}
```

The guard covers two cases: the stop reason is something other than `tool_use`, or no tool call was found. In either one, `continue` leaves state untouched so the loop exits normally.